The same Claude API key is pasted into four places at a knitting-pattern conversion site: two CI secret stores, a server's environment file and a deploy script. Each rotation misses one of them. The site runs on AWS, where IAM already identifies every workload.

Workload Identity Federation (WIF) lets those workloads authenticate to the Claude API with short-lived OpenID Connect (OIDC) tokens from an identity provider (IdP) that the organization already operates. AWS IAM qualifies, as do Google Cloud and any standards-compliant OIDC issuer. The workload presents a signed JWT from that provider and receives a short-lived Anthropic access token, so no static secret exists to mint, store in CI, rotate or leak.

Federation is only as strong as the IdP that signs the JWT. The team should pair it with the provider's own controls, such as conditional access and audit logging.